Two events end billing for a certain kind of linked customer in Claude Platform OAuth's Linked billing beta. One is the end of that customer's connection to the app. The other is the app turning off operator-only authentication, after which only customers' own access tokens can bill. Until either happens, the app keeps billing the customer as its operator service account. The customers in question are those whose approval included only the deprecated scope `org:billing_attribution`.